# Code review: Claude Code configuration after the 2.1.354 upgrade

A teammate proposed this environment for a self-hosted runner and for developers' terminals:

```bash
export ANTHROPIC_DEFAULT_OPUS_MODEL=claude-opus-5-5
export OTEL_LOG_ASSISTANT_RESPONSES=0
export CLAUDE_CODE_IMAGE_THUMBNAILS=0
```

**Line 1: incomplete.** Claude Code 2.1.354 (December 21, 2026) changed the self-hosted runner's default Opus and its default Sonnet, and sessions without access or quota can fail, hang or switch model. Set `ANTHROPIC_DEFAULT_SONNET_MODEL` too. Even with both variables, a session sent `claude-opus-5-6` by name isn't covered. If our gateway lacks that model, we should add it or set `"fallbackModel": ["claude-opus-5-5"]` in the runner's settings.

**Line 2: wider effect than before.** In 2.1.354, detailed beta tracing changed so that a value of `0` also leaves `response.model_output` off request spans. Our trace view reads that attribute, so unset the variable or set it to `1`.

**Line 3: fine.** This turns off the image thumbnails that 2.1.353 (December 18, 2026) added to the fullscreen transcript in Ghostty and kitty. They don't appear on third-party providers. Anyone who likes clicking a thumbnail to enlarge it should drop this line.

**A note for later.** If we ever set an `inference_geo` in `CLAUDE_CODE_EXTRA_BODY`, remember that 2.1.354 changed status summaries and `--bg` names to send it. They use the session's model if the small model, set by `ANTHROPIC_DEFAULT_HAIKU_MODEL`, is Haiku 4.5.